Coverage for linked cloud accounts extends to five platforms: Amazon Bedrock, Claude Platform on AWS, Claude Models on Google Cloud (Anthropic managed), Claude Models on Google Cloud (Google managed), and Claude in Microsoft Foundry. The feature lets an organization prove that it administers an AWS account, Google Cloud project, or Azure subscription, so that its approved Anthropic programs can apply there. Being on the list doesn't mean a platform has every program, and linking can't make a program work where the platform doesn't offer it.